Project retention under Claude Enterprise custom data retention controls starts from the time the project was last updated. An update includes creating a chat in the project or modifying the project knowledge base. When the retention period measured from that last update runs out, the project is permanently deleted together with the chats and artifacts inside it.